**Choosing how to measure one latency change on the Claude API**

Before timing a change to a Claude API workload, decide which measurement can detect its effect, and take the cheapest one that can. An *eval* here is the project's set of test tasks with a quality check. A *probe* is a timing of one request shape.

| The change | Measure it with |
|---|---|
| Alters what the model sees or writes across a task | The whole eval |
| Caching, a shorter prompt, a per-call setting | One request shape, timed with a probe |
| Acts on the shape of traffic | The logs |
| A limit | A count on recorded runs |

Suppose you reorder a long prompt so that static content comes first and can be cached. One request shape shows whether the wait fell, so a full eval run is more than the timing question needs. If you instead cap how long tasks may run, count over runs you have already recorded. For a change whose effect depends on how traffic is shaped, look at the logs.

The cheap route answers only the question of speed. Seconds reveal nothing about whether answers stayed good, so a change that looked faster on a single request has to pass the eval before anyone calls it a win.

Sometimes the whole eval is the right route, but the budget can't pay for the repeated runs needed to see the noise. A slice of the eval is then acceptable, provided the outcome is described as a direction, such as "appears faster", and no number is claimed.